**Q: Three services, three old Opus versions: 4.0, 4.1 and 4.5. Does each need its own upgrade target, or can I standardize?**

You can standardize on Claude Opus 5.6, `claude-opus-5-6`, which is the suggested replacement for all three. What differs is the urgency. Claude Opus 4 (also called 4.0) was retired on Jun 15, 2026 and Claude Opus 4.1 on Aug 5, 2026, so both are no longer available. Claude Opus 4.5 (`claude-opus-4-5`) is deprecated, meaning it is retiring soon, with a retirement date of 2027-01-22. Move the two retired services first and the 4.5 service before that date.

These statuses and dates apply to the Claude API, Claude Platform on AWS, Claude Models on Google Cloud (Anthropic managed) and Microsoft Foundry. Amazon Bedrock and Claude Models on Google Cloud (Google managed) set their own schedules.